**I sent Claude a string, so I treated the reply's `content` as a string too, and my template printed brackets. What went wrong?**

The two directions differ in the Claude Messages API. In a request, a message's `content` may be either a plain string or an array of blocks. In a response, `content` is an array of blocks, and the words are in a block's `text` field:

```json
{
  "id": "msg_01XFDUDYJgAACzvnptvVoYEL",
  "type": "message",
  "role": "assistant",
  "content": [{"type": "text", "text": "Hello!"}],
  "model": "claude-opus-5-6",
  "stop_reason": "end_turn",
  "stop_sequence": null,
  "usage": {"input_tokens": 12, "output_tokens": 6}
}
```

Alongside `content`, the response carries `id`, `type`, `role`, `model`, `stop_reason`, `stop_sequence` and `usage`. Find the block whose `type` is `text`, because it can follow a `thinking` block.